The variable named `AWS_BEARER_TOKEN_BEDROCK` is how SDK code receives an Amazon Bedrock API key, the bearer token used with Claude in Amazon Bedrock on the `bedrock-mantle` endpoint. Set it in the environment of the process that runs Anthropic's client SDK:

```bash
export AWS_BEARER_TOKEN_BEDROCK="<token>"
```

This variable is the SDK route. A program that builds its own HTTP requests puts the token in a header instead, either `x-api-key` or `Authorization: Bearer <token>`, and that header takes the place of signing each request.